**Success response of Create Federation Issuer**

Create Federation Issuer, the Claude API endpoint `POST /v1/organizations/federation_issuers`, answers a successful registration with HTTP 200. The body is a `FederationIssuer` object, the record of an external OIDC identity provider trusted for workload identity federation. Its `type` is `"federation_issuer"`, and its `id` is the issuer's tagged ID. In the example response, that ID begins with `fdis_`:

```json
{
  "id": "fdis_01SDCCSbTxrXDpWc1phhtcfK",
  "type": "federation_issuer"
}
```

The other fields of the response are omitted above.